Three things become impossible for a Claude Managed Agents memory store (public beta) in one particular state: attaching it to a new session, updating the store, and creating or updating the text files, called memories, that it holds. A session attached beforehand stays attached but has its new memory writes refused. This state is permanent, with no way back to an active store, and the operation that causes it is `archive`.